**A plugin blocked by stray system files**

Validation for Anthropic's directory can block a plugin for files that aren't part of the plugin at all. If system files are in the folder, the plugin doesn't pass. The fix has two parts, both done before you push to GitHub: remove the entries from the plugin folder, and list them in `.gitignore`. The names to look for are `.DS_Store`, `Thumbs.db`, `desktop.ini`, and `__MACOSX`.